**Bringing back a session removed from the agent view list in Claude Code**

A session deleted from the list in Claude Code's agent view became reachable again with version 2.1.212 on July 17, 2026. Past sessions, deleted entries among them, were offered in a picker, and the chosen one came back running as a background session. The picker opened when the user typed `/resume` in the agent view.